**Why threads don't resume or tool runners ignore the resume limit**

Suppose a Python app turned on automatic resuming in the Anthropic SDK, yet its message threads (beta, server-kept conversations) never continue a cut-off turn and its tool runners disregard `max_resumes`. Both symptoms appear when the resuming middleware is wrapped in some other middleware. The fix is to hand `BetaAutoResumeMiddleware` straight to the client, either through the `middleware` argument or through `with_middleware()`, with no wrapper around it.

```python
from anthropic import Anthropic, BetaAutoResumeMiddleware

# direct, not wrapped in another middleware
client = Anthropic(middleware=[BetaAutoResumeMiddleware(max_resumes=3)])
```